Yuki is writing a logger that records every browser action an agent requests. She wants to know which fields always appear, and how to tell who asked for each action.

Browser tool use blocks in the Claude Messages API, such as `BrowserScrollToolUseBlock`, share one layout. The `type` is `"tool_use"`, and the `id` is a string matching the pattern `^[a-zA-Z0-9_-]+$`, which allows letters, digits, underscores and hyphens. The `input` is specific to the tool, so a scroll block carries a `BrowserScrollInput`. The `name` gives the tool, for example `"scroll"`, and `toolset_name` is `"browser"`.

The remaining field answers her second question. The `caller` field, of type `ToolUseCaller`, identifies which party invoked the tool call: the model directly, or a server tool on its behalf. Her logger can select blocks by `toolset_name` and then branch on `name`.